"Decagon delivers white-glove customer service at scale with Claude" is an Anthropic case study about Decagon, a software platform that creates AI customer support agents with Claude. It opens with two headline figures. One is a 70% reduction in over-inferencing rates. The other is 98% positive developer feedback on AI comments. Both numbers are presented at the top of the case study, ahead of its description of Decagon's product.